A student building her first iPhone game wants to sell extra levels. She has a bundle ID but isn't sure how to register the app with her purchase backend or what code to put in the app afterward.

The `/rc:create-app` command in the RevenueCat plugin for Claude Code walks a user through setting up an iOS or Android app, including store credentials and SDK code snippets. For an iOS app, she names the platform and a bundle ID:

```
/rc:create-app ios com.myapp.bundle
```

Here `com.myapp.bundle` is a placeholder, so she would type her game's real bundle ID in its place. If she later ships an Android version, the same command handles Android app setup too.